**Code Review: Two Python Chunkers for a RAG Pipeline**

The change adds two functions that split documents into chunks for a Retrieval Augmented Generation (RAG) pipeline built with the Claude API.

```python
import re

def chunk_by_char(text, chunk_size=150, chunk_overlap=20):
    chunks = []
    start_idx = 0
    while start_idx < len(text):
        end_idx = min(start_idx + chunk_size, len(text))
        chunk_text = text[start_idx:end_idx]
        chunks.append(chunk_text)
        start_idx = (
            end_idx - chunk_overlap if end_idx < len(text) else len(text)
        )
    return chunks

def chunk_by_sentence(text, max_sentences_per_chunk=5, overlap_sentences=1):
    sentences = re.split(r"(?<=[.!?])\s+", text)
    chunks = []
    start_idx = 0
    while start_idx < len(sentences):
        end_idx = min(start_idx + max_sentences_per_chunk, len(sentences))
        current_chunk = sentences[start_idx:end_idx]
        chunks.append(" ".join(current_chunk))
        start_idx += max_sentences_per_chunk - overlap_sentences
        if start_idx < 0:
            start_idx = 0
    return chunks
```

**On `chunk_by_char`.** This is size-based chunking. By default it takes 150 characters, appends them, then backs up 20 characters before starting the next chunk. Keep that step back. Overlap means neighboring chunks share some characters, which supplies extra context and helps keep words and sentences intact where a cut lands badly. The conditional correctly ends the loop after the final chunk.

**On `chunk_by_sentence`.** Here the unit is the sentence. The regular expression breaks at whitespace that follows a period, exclamation mark or question mark. Groups hold up to 5 sentences by default, and the start index advances by 4, leaving 1 sentence shared between consecutive chunks. That overlap is optional and is set by `overlap_sentences`.

**On the default.** The author proposes `chunk_by_char` as the production default, which matches common practice. Size-based chunking with overlap is frequently chosen for production because it is simple, reliable and independent of document type. Expect consistently reasonable chunks that leave the pipeline running, not perfect ones.

Approved.